Four known ways for an owner's business briefing to go wrong are documented in Anthropic's small-business plugin: QuickBooks comes back in an unexpected state, Gmail authentication fails in the middle of the briefing, Claude asks for permission before pulling data, or Claude posts to Slack without explicit confirmation. Each case is written up as a Bad example set against a Good one. The briefing is called a pulse, and the cases are collected in `gotchas.md`, a reference file for the business-pulse skill in the anthropics/knowledge-work-plugins repository on GitHub.